**`memoryStores.get` and `memoryStores.update` govern individual memories**

`memoryStores.get` and `memoryStores.update` control access to the contents of a memory store on Claude Models on Google Cloud (Anthropic managed), because memories and memory versions have no IAM permissions of their own. The first allows reading the store, its memories and its version history. The second allows these writes:

```
POST   /v1/memory_stores/{memory_store_id}/memories
POST   /v1/memory_stores/{memory_store_id}/memories/{memory_id}
DELETE /v1/memory_stores/{memory_store_id}/memories/{memory_id}
```

In order, the three routes create, change and delete a memory.